**Risk detection on self-hosted Managed Agents says "Last checked 6 of 9 sessions". Where do I click to see the three it skipped?**

The page gives only the count, so you need the server log. Search it for these lines, which name the sessions:

- `call failed`
- `no usable reply`
- `session not reviewed`
- `session left out`

A session can be left out because it's too large, or because the check reached a limit. Watch how the numbers change over time as well. If the gap between checked and total sessions grows, the server might have lost access to the model that does the reviews.